**Test plan: does our gateway look like a browser to the Claude API?**

The gateway under test receives requests from web pages and calls the Claude API. The API applies its browser rules only to requests that carry an `Origin` header. Browsers add that header, and server-side HTTP clients normally omit it. Every case below uses a valid credential.

| Case | Request reaching the API | Expected treatment |
| --- | --- | --- |
| 1 | Built new by the gateway, no `Origin` | The browser header rule and the browser block don't apply |
| 2 | Forwarded unchanged, `Origin` kept, no opt-in header | Handled as a browser request and not accepted |
| 3 | `Origin` plus the opt-in header, no blocking setting | Accepted as a cross-origin (CORS) request |
| 4 | `Origin` plus the opt-in header, blocking setting in force | 401 `authentication_error` |

The opt-in header is `anthropic-dangerous-direct-browser-access: true`. The TypeScript SDK sends it when `dangerouslyAllowBrowser` is `true`. In a real page, calling Claude that way puts the key where the page's users can read it.

Case 4 arises only in an organization or workspace whose settings block browser requests. Those settings include legacy zero data retention (Legacy ZDR) and HIPAA readiness. The error message starts with `CORS requests are not allowed for this Organization`. The opt-in header doesn't lift the block, and no Claude Console setting overrides it, so testers shouldn't file this result as a bad credential.

**Pass condition.** All production traffic matches case 1. If case 2 appears, the gateway is relaying the browser's request with its `Origin` header intact, and the fix is to have the gateway create a new request to the Claude API.